`replyToMode`, `textChunkLimit` and `chunkMode` are the keys in the Discord plugin's `access.json` that control how long replies are split into chunks. `replyToMode` sets threading on chunked replies and takes `first`, `all` or `off`. `textChunkLimit` is the split threshold; Discord rejects messages over 2000 characters. `chunkMode` is either `length`, which cuts at the limit, or `newline`, which prefers paragraph boundaries. The plugin is for Claude Code and belongs to anthropics/claude-plugins-official.

```jsonc
"replyToMode": "first",
"textChunkLimit": 2000,
"chunkMode": "newline"
```